January 5, 2027 is the date from which Anthropic said it would switch off one Claude Code feature for people using Claude Code through Anthropic's own API and apps, with Claude Enterprise in AWS Marketplace excepted. The announcement came on December 21, 2026, in a Claude changelog entry carrying the label "Deprecated". The feature in question was the experimental advisor, which supplies input from a second model.